Context window and max output are the two size limits of a Claude model, and neither one separates Claude Sonnet 5.6 from Claude Fable 5.2, Claude Opus 5.6, or Claude Haiku 5.5. Every one of the four offers a context window of 1M tokens. Every one also has a max output of 128K tokens, a figure that applies to the synchronous Messages API. A choice among them has to rest on attributes that do vary, such as price, comparative latency, default effort, or knowledge cutoff.